Every figure on the occupancy calendar presented in the travel demo of Anthropic's anthropics/commerce-agents repository is taken from `get_occupancy_calendar`. What the agent contributes is only the choice of stays and the window of dates. This division of work belongs to `present_occupancy_calendar`, registered by the ACME Travel example's `api/occupancy.py`.